**I wrote a validation rule that rejects any Compliance API activity older than our enablement date. Safe assumption?**

Only if your organization is not enrolled in Access Transparency. Most activity in the Compliance API Activity Feed starts at the point when the API was first enabled, because earlier activity is not backfilled. Access Transparency events work differently: for enrolled organizations, they are recorded even while the Compliance API is off.

An enrolled organization's feed can therefore hold legitimate Access Transparency events dated before first enablement, and your rule would discard them. Exempt those events from the check. Finding them does not mean that other activity from the same period is available, since that activity was never recorded.